One shared helper function builds every request for an in-game character dialogue service, which calls Claude Opus 5.5, Claude Opus 5, and Claude Opus 4.8 in fast mode. The developer wants to drop the `fast-mode-2026-02-01` beta header from that helper. Removing it everywhere would be a mistake, because the rule depends on the model.

On October 15, 2026, fast mode left research preview for Claude Opus 5.5 only. From that date, Claude Opus 5.5 needed no access request and no beta header, and it received a default fast mode rate limit in the Start, Build, and Scale usage tiers. Requests to it that still send the header keep working. Fast mode for Claude Opus 5 and Claude Opus 4.8 remained in research preview, so fast mode requests to those two models must keep the header. Leaving it in the shared helper works for all three.